Aisha, a product manager who also writes some code, has only a vague idea: customers should find old invoices more easily. She wonders how a guided workflow handles a request that loose. Phase 1, Discovery, of the `/feature-dev` command in the Feature Development Plugin (anthropics/claude-plugins-official) has the goal of understanding what needs to be built.

The command tells Claude to begin by creating a todo list with all phases. If the feature is unclear, Claude asks the user three things: what problem they are solving, what the feature should do, and whether there are any constraints or requirements. It then summarizes its understanding and confirms it with the user. Those three questions are conditional on the request being unclear, as Aisha's is.